Image input is one of the capabilities that a `ClaudeModel` declares in Claude for Foundation Models, the beta Swift package for Apple's OS 27 betas. A model that includes it declares the vision capability of the Foundation Models framework. Your app supplies image content through the framework's standard session API, and the package handles conversion to the Claude API's image format.